**Decision guide: choosing a BigID plugin skill by the output you want**

Four skills in the BigID plugin for Claude each produce a distinct artifact. The descriptions below follow the plugin's Claude marketplace listing.

**If the goal is an interactive graph,** the skill is bigid-access-graph. It uses BigID Access Intelligence (ACI) data to show how users, groups, permissions and data resources relate to one another.

**If the goal is a new form definition,** the skill is bigid-create-assessment-template. It builds and creates a brand-new BigID PIA custom template, which is the reusable form definition. An uploaded Word, Excel or PDF document can be the starting point. When no document is supplied, the skill interviews the user instead.

**If the goal is a report,** the skill is bigid-regulations-and-frameworks. Its output is a compliance evidence report, delivered as a PDF and generated from live BigID MCP data. The mapping target is either a named regulation, law, executive order or supervisory framework, or a custom policy that has been uploaded.

**If the goal is Jira tickets,** the skill is bigid-create-jira-tickets-for-policy-violations. It starts from the BigID Security Posture risk cases for a given policy and turns them into tickets, with each data source getting one ticket. Requests to "ticket," "file," or "track" BigID findings are what it is meant for.

Uploads play a different part in two of these skills. In bigid-create-assessment-template, the uploaded document is the material from which the template is built. In bigid-regulations-and-frameworks, the uploaded custom policy is what the evidence report is mapped against.